**If we prototype in the cloud and self-host later, how much of the prompt and tool config gets rewritten?**

None of the agent definition does. Claude Managed Agents (beta) puts the model, the prompt, and the tools on the agent. The environment only sets where tools and code run, so the same definition serves a cloud environment (Anthropic runs the sandbox) and a self-hosted sandbox (you run it).

An agent defined with `claude-sonnet-5`, a prompt, and a tool list keeps all three. To switch, you keep the agent, create a `self_hosted` environment, and reference its ID in new sessions and deployments. The surroundings do change: a self-hosted sandbox lacks the cloud container's preinstalled runtimes and packages and has whatever your worker program provides.